A whole merge queue can appear frozen when only one pull request is at fault, because the queue works through PRs in order. To catch this, a triager looks at two things about the PR in first position: its own status, and the length of time it has stayed there. Anthropic's On-Call Kit places this step second among the first checks in its fictional example file `skills/triage/references/merge-queue.md`, under the heading "Is the head stuck?"